Who operates the container in which a Claude Managed Agents session runs bash, edits files and executes code? That depends on the environment's type. If you want to operate it yourself, so that its filesystem contents and outbound network traffic stay within your environment, set `config.type` to `"self_hosted"`. If Anthropic should operate it, use `"cloud"`. Self-hosting relocates tool execution only: the agent loop stays on Anthropic's orchestration layer.